**Q: I'm fairly new to the Claude API and working in Go. A teammate's code reads something called stop_details off a message response, but my older copy of the SDK doesn't seem to have it. Which release brought it in?**

Structured `stop_details` was added to message responses in version 1.29.0 of the Anthropic Go SDK (anthropic-sdk-go), released on 2026-04-01. A copy at 1.28.0 (2026-03-31) or earlier predates it, so upgrade to 1.29.0 or later.

One later change matters if you use the beta types. Version 2.27.0 (2026-12-22) made `stop_details` a union in the beta types, so on that version check its type before reading a refusal's fields.